**I maintain a plugin in my own repo and want to use a noun from one of Claude Code's built-in mods. I figure I have to copy that mod's type file into my project by hand?**

You don't. A plugin that lives outside the anthropics/claude-code repository and depends on a mod's noun, something the mod adds to `$`, lists that mod under `dependencies` in its `plugin.json`. The engine then places the mod's noun contract, the declaration file holding that noun's types, in your plugin's `.claude-plugin/types`, next to `claude-code/`. Your part is declaring the dependency; laying the contract into that folder is done by the engine.